A property manager is out at a building inspection with only her phone. She remembers that she needs meter readings pulled from a utility dashboard, and her office computer is still on. Can Claude do the web work from here?

That depends on the state of the office machine. Claude Cowork's built-in browser lives in the Claude desktop app. From the web or a phone, Claude can still drive it as long as the user's desktop app is open and online. If she left the app running on a connected computer, she can give Claude the task from her phone.

If the app is closed or offline, that condition isn't met. On the web without the desktop app, the Claude in Chrome extension remains the way to give Claude a browser.